**From an empty Ruby script to a running Managed Agents session**

Someone writing a first Claude Managed Agents script in Ruby may reach for the session call straight away, but there would be nothing for that session to point at. An agent has to exist beforehand. The script therefore begins with `client.beta.agents.create()` and keeps the returned object. When it opens the session, it identifies that agent in one of two ways:

```ruby
agent: agent.id                                               # plain ID
agent: {type: "agent", id: agent.id, version: agent.version}  # typed hash
```

Either line goes into the arguments of `client.beta.sessions.create`.